**Q: I'm new to comps. Once Claude has a peer table in the initiating-coverage skill, how does it get a value range for the company being covered?**

Task 3 of the initiating-coverage skill in anthropics/financial-services takes the target's NTM (next twelve months) EBITDA from the financial model and multiplies it by peer NTM EV/EBITDA multiples. The peer median gives the central implied enterprise value (EV). The 25th percentile gives the conservative figure and the 75th percentile the optimistic one, and those two bound the comps valuation range. The workflow's illustrative figures use NTM EBITDA of $550M:

```
Median:          $550M × 13.8x = $7,590M
25th Percentile: $550M × 12.5x = $6,875M
75th Percentile: $550M × 14.1x = $7,755M

Valuation Range (Comps): $6,875M - $7,755M
Midpoint: $7,315M
```